**Routines and artifacts of a removed Claude Tag channel**

Routines are a channel's scheduled tasks in Claude Tag, and removing the Slack channel deletes them permanently, along with the artifacts published from the channel. Two groups of artifacts can remain: those that a person now owns, and those published before the channel got its current ID. Removal can be requested through the Claude Tag API, which is in beta and available only to Claude Enterprise organizations.